**Briefing: Thomson Reuters' Pilot of Claude Cowork**

**What was tried.** Thomson Reuters ran a pilot of Claude Cowork with Claude Enterprise. The participants were teams that don't typically build software.

**What the company saw.** Non-developers went further into automation and light prototyping, and they did so with the documents and data that they already handled every day.

**What persuaded doubters.** Anthropic's guide "Deploying Claude across your organization" reports that a demo was not what changed the skeptics' minds. They came around after a couple of hours spent running real workflows.

**What leadership said.** Joel Hron, CTO of Thomson Reuters, described the effect this way: "Claude Cowork helps teams do work at a scale that was hard to justify before. The human role becomes validation, refinement, and decision-making. Not repetitive rework."

**The surrounding framework.** Anthropic presents the pilot alongside its maturity model for Claude Cowork, which runs from Level 0 to Level 4. In that model Level 0, chat-style question and answer, is where almost everyone is, and Anthropic calls it "a perfectly fine place to be on day one." The model gives a deployment two jobs: to move each user one level above where they currently stand, and to make sure the path upward is paved. It also says that nobody needs to arrive at Level 4 within the first month.